Incorrect behavior, a failing test, and a misleading result are outcomes a reviewer can check a bug against, whereas a word like "important" names no specific bar. That difference matters when one pass has to produce an already filtered list of review findings. For single-pass self-filtering with Claude Opus 4.8, make the reporting threshold concrete, naming both what to include and the narrow class to leave out:

```text
report any bugs that could cause incorrect behavior, a test failure, or a misleading result; only omit nits like pure style or naming preferences.
```